`UserMessageParam` represents a user turn in a request to the Claude Message Batches API from the Anthropic C# SDK. Its text goes in `Content`, and it is placed in the `Messages` list inside the request's `Params`, using C# collection-expression brackets:

```csharp
Messages = [new UserMessageParam { Content = "Hello" }],
```

The `Requests` list of `BatchCreateParams` uses the same bracket syntax. Its entries are target-typed `new() { ... }` expressions, so no type name is spelled out for them.